An IT administrator at a publishing house has an Admin API key saved in his password manager and plans to use it to take a service account out of a workspace. That plan will not work.

Remove Workspace From Service Account, in the Claude API's beta organization API (`DELETE /v1/organizations/service_accounts/{service_account_id}/workspaces/{workspace_id}`), does not accept Admin API keys. It requires an OAuth access token carrying the `org:admin` scope. He has two ways to obtain one. The first is to log in from the command line:

```bash
ant auth login --scope org:admin
```

The second is a workload identity federation rule. Whichever route he takes, the resulting access token goes in the request's `Authorization: Bearer` header in place of the Admin API key he had intended to send.